A data engineer sent his Claude Code session off to run unattended before lunch, expecting the dynamic workflow it was running to be finished on his return. He opens the conversation and finds a notice that the workflow `could not be resumed`.

Dynamic workflows are treated differently from background shell commands and `/loop` tasks, which keep running when `/background` moves a conversation into a background session. A running dynamic workflow continues only when Claude relaunches it in the background session, and Claude Code can ask the user to approve that relaunch first.

To get it going, he opens agent view (in research preview) with `claude agents`, attaches to the session's row, and asks Claude to relaunch the workflow, approving the relaunch if prompted. The workflow's subagents that were still running when he backgrounded the session start over and spend their tokens again.